**My admin enabled the automatic copy in Claude Desktop on 3P, so I assumed my claude.ai conversations would arrive too. Where are they?**

The automatic copy in Claude Desktop on third-party (3P) doesn't fetch anything from claude.ai. Its job is local: it copies the chats, tasks, and Code sessions that the app stored on this computer under an earlier third-party configuration.

Your claude.ai conversations and projects come over through the import wizard instead. The wizard is also the tool for any local sessions that the automatic copy missed. It is off by default and needs your administrator to set `claudeAiImport` with `enabled` set to `true` in the managed configuration. If your administrator also set `allowedOrganizationUuids`, you can import only from a listed claude.ai organization, and the wizard's option for earlier local sessions is turned off.